**Q: I've managed leave administration for years, and the deadlines are what worry me. What in the Employment Legal plugin for Claude watches them, how often, and for which laws?**

That job belongs to leave-tracker, an agent in the Employment Legal plugin that runs weekly. It monitors open employee leaves that carry hard legal deadlines. The leave types named for it are FMLA, state equivalents such as CA CFRA and NY PFL, USERRA, and ADA leave as accommodation. CA CFRA and NY PFL are given as examples of state equivalents. Along with monitoring, leave-tracker fires decision-point alerts, in line with the plugin's stated aim of tracking leave deadlines before they are missed.